Stefan, a platform engineer, uses traces from Claude Code to debug slow automated runs. After an update he opened a trace and found that the prompt text and tool information he used to read there were missing.

He was using Claude Code's beta tracing, which records spans, the timed steps of a trace, with attributes attached. Claude Code 2.1.101 (April 10, 2026) improved beta tracing to honor three environment variables: `OTEL_LOG_USER_PROMPTS`, `OTEL_LOG_TOOL_DETAILS`, and `OTEL_LOG_TOOL_CONTENT`. From that release, sensitive span attributes were no longer emitted unless the user opted in.

The missing data was therefore intended behavior. To get it back, Stefan had to opt in through the variables that matched what he wanted to see: user prompts, tool details, or tool content. The tracing feature was in beta at the time of this change.